# Routing card: where to look for an answer about Security posture

Security posture in claude.ai gives each recommended security control a result, and people can record attestations (statements of how the organization stands on a control). The Compliance API exposes this data in two ways: events in the Activity Feed, which record changes, and an endpoint that returns current results. Match the incoming question to a row.

| Question | Where the answer is |
| --- | --- |
| Who accepted this risk, and when? | Security posture events in the Activity Feed |
| Until when was it accepted? | Security posture events in the Activity Feed |
| Which risks are in effect? | Current results from the endpoint |
| What should the dashboard display? | Current results from the endpoint |
| Are the events that we stored correct? | Stored events checked against current results |
| Can we be alerted to a risky change? | Events, which can drive alerts |
| Can the data share a schema with our other logs? | Events mapped to the Open Cybersecurity Schema Framework (OCSF) |
| What reason did the person write? | Neither one |

## Notes on two rows

The "until when" answer is not always a date. Saving an attestation normally sets its end date 90 days after the save, but the person saving it can choose to save it without an end date, and then it has none.

The written reason is the attestation's comment: the answer, up to 2,000 characters, to a question that the Security posture page can ask and sometimes requires when someone attests. The endpoint returns no comments. An Activity Feed activity never includes the comment and gives no sign that one exists, so an event without a comment says nothing about whether one was written.